Intersect the model lists of all platforms that support keeping thinking valid after an API-written summary, and three names remain. Azure-hosted Microsoft Foundry removes every Fable and Mythos model plus Claude Opus 5.6, and Amazon Bedrock removes Claude Sonnet 5.6. What is left works with the compaction and preserved thinking beta on those two platforms as well as the Claude API, Google Cloud (Google managed), Anthropic-hosted Foundry and Claude Platform on AWS: Claude Haiku 5.5, Claude Sonnet 5.5 and Claude Opus 5.5.